**Lost the secret I put in a Claude Tag Bundle credential. Can I read it back from the API?**

No. Anthropic's beta organization API has two endpoints for reading a Bundle's credentials, and neither returns a secret:

```
GET /v1/organizations/claude_tag/bundles/{bundle_id}/credentials
GET /v1/organizations/claude_tag/bundles/{bundle_id}/credentials/{credential_id}
```

The first is List Bundle Credentials, which lists the credentials the Bundle holds, newest first by `created_at`. The second is Get Bundle Credential, which returns the single credential named by `credential_id`. Both let you see which credentials a Bundle has, with the secret left out.